Ingrid's TypeScript MCP server for library catalogs works on her laptop, but it has never been released anywhere. She wants it in the MCP Registry (currently in preview), which hosts only metadata, so the package has to reach npm first.

Before releasing, she adds the `mcpName` property to `package.json`; the MCP Registry uses it to verify that the npm package matches the server's metadata. Then she builds the distribution files and publishes:

```bash
# Install dependencies
npm install

# Build the distribution files
npm run build

# If necessary, authenticate to npm
npm adduser

# Publish the package
npm publish --access public
```

The `npm adduser` command is needed only if Ingrid has to authenticate to npm. With the package on npm, she can go on to publish the server itself with the `mcp-publisher` CLI tool.